Tomasz builds charts of which tools his engineers' Claude Code sessions call most. Every team names its MCP (Model Context Protocol) tools differently, so his legend has sprawled into hundreds of entries, and he has been maintaining a rename table by hand.

Grouping by `tool_name_safe` replaces the table. This attribute sits on the `claude_code.tool` span in Claude Code's OpenTelemetry traces (beta) and requires Claude Code v2.1.268 or later. It is a form of `tool_name` containing no user-chosen names. Built-in tools keep their names exactly. MCP tools are reported as `mcp_other`, with one exception: tool names that match a few fixed shapes pass through unchanged, such as `playwright` tools named `browser_*`. Tomasz will therefore see the built-in tools, an `mcp_other` bucket, and any of those fixed-shape names. When he needs the actual name of a tool, `tool_name` on the same span has it.